bunq's team, quoted in Anthropic's customer story about the European neobank's use of Claude, said it is "just scratching the surface of what AI can do for banking." The team also explained how it sees the fit between the two companies: "Anthropic's focus on trust, safety, and reasoning aligns perfectly with bunq's mission to make life easy without ever compromising security."